An IT administrator who supports a law office is weighing three adjustments and wants to know what each would actually do. The office uses the Legal Builder Hub plugin from Anthropic's claude-for-legal repository.

The plugin's `customize` skill tells Claude to explain downstream effects before writing a change, and it offers example wording for three cases.

For a newly watched registry, meaning a GitHub repository or URL the hub pulls community skills from: "`/registry-browser` will search this registry alongside the existing ones. `/auto-updater` will check it on its next run."

For QA strictness moved from strict to middle: "`/skills-qa` will report the same findings but not block install on the medium band unless you confirm."

For auto-update switched from on to off: "The hub will prompt you before applying updates instead of applying them automatically."